**A request that defines 30 tools: the typical token reduction**

Thirty definitions fall inside the band of 10 to 49 entries in `tools` for which production Claude API traffic shows a typical token saving of 20 to 40 percent. That figure applies when programmatic tool calling is enabled, so that Claude can invoke the tools from a script in the code execution container instead of making a model round trip for each call. It needs the code execution tool in version `code_execution_20260120` or newer. Tool count alone does not fix the outcome, because real savings shift with the shape of the work.